**Q: I got as far as `response.result().succeeded()` on my Claude batch output in Java, and now I'm lost. How many more hops until I reach the words Claude wrote?**

A few more. In the Anthropic Java SDK, a succeeded Message Batches API result wraps a message, the message holds content blocks, and a block may hold text. For a `MessageBatchIndividualResponse` named `response`:

```java
String id = response.customId();
response.result().succeeded().ifPresent(ok ->
    ok.message().content().forEach(block ->
        block.text().ifPresent(text -> System.out.println(id + ": " + text.text()))));
```

Reading from the outside in, `ok.message()` gives the reply message, `.content()` gives its blocks, `block.text()` is present for a text block, and `text.text()` is the value to print. Prefixing the line with `id`, taken from `response.customId()`, ties the reply to its original request.